A speech-writing service has its agent redraft a keynote until it meets a client's rubric. Users stare at one spinner throughout and can't tell whether the speech is being written or being judged.

Claude Managed Agents names its event types in dot notation, grouped by namespace, and the `span` namespace separates the two activities. `span.model_request_start` and `span.model_request_end` mark that model inference started and completed. `span.outcome_evaluation_start`, `span.outcome_evaluation_ongoing` and `span.outcome_evaluation_end` report the grader's progress in outcome-oriented sessions, where a `user.define_outcome` event starts a rubric-graded iterate loop.

The interface can show "Checking against your brief" from the evaluation's start event until its end event, and use the model request pair for the inference indicator. Routing on the prefix before the first dot sends all five types to one handler. The stream-only preview events `event_start` and `event_delta` are the exception to the naming convention and need a separate branch.